A systems administrator is reviewing an add-on before his team adopts it. Part of it is described as firing automatically at certain moments while someone works with Claude, and he needs to know where that activity happens: somewhere remote, or on each employee's workstation.

Those parts are hooks, one of the capabilities that a plugin can add along with skills, slash commands, and sub-agents. In Claude Desktop for Claude for Government, a plugin's hooks run on the user's own machine, at defined points during a session. To see what an installed plugin provides, he goes to **Plugins** in the sidebar and opens it, and he can turn it off or remove it there. If the plugin came from an uploaded `.zip` file, it is not controlled by Anthropic, and Claude Desktop reminds users to install only plugins they trust.